An archivist's assistant is helping to automate a desktop catalog program in which a record responds to two quick clicks. Sometimes the pointer is already over the record, and sometimes the record is elsewhere on screen.

One input type in the Claude Messages API covers both cases. `ComputerDoubleClickInput`, used by the computer toolset's `double_click` action, double-clicks the left mouse button at a specified (x, y) pixel coordinate. If `coordinate` is omitted, the double-click happens at the current cursor position.

When present, `coordinate` is an array of exactly two numbers. The first is x, in pixels from the left edge, and the second is y, in pixels from the top edge. This input targets a point 640 pixels across and 210 pixels down:

```json
{ "coordinate": [640, 210] }
```